**Detection engineer here. My boss wants an alert when someone signs off on a risk in claude.ai's Security Center, with OCSF-shaped logs. What's the data path?**

It runs through the Compliance API Activity Feed. Changes recorded on the Security posture page (headed Security Center) appear there as events, and those events are what you send to your security information and event management (SIEM) system. A team that already ingests the whole Activity Feed is receiving them today.

Once they land, the events support what your boss asked for. You can write alerts for risky changes, and you can normalize the events to the Open Cybersecurity Schema Framework (OCSF). They also tell you who accepted which risk, when that happened, and until when the acceptance runs. The Compliance API must be enabled first.